Lena started a large refactoring in a Claude Desktop SSH remote session, closed her laptop, and boarded a three-hour flight. On landing, she opened the app and saw `Claude Code on <host> stopped before finishing`, with her server's name in place of `<host>`.

Users see this message when the host's unattended time limit ends a running turn, a turn being Claude's work until it finishes responding. Administrators can set that limit on Linux hosts to stop Claude Code engines after a period with no connection from Claude Desktop (version 6.6395.0 or later).

The turn is lost, along with its shell commands and background tasks. The conversation is kept, so Lena doesn't need a new session. To continue, she selects **Try again** or sends a message. If the remaining work is long, staying connected keeps the count toward the limit from running.